Accountants at an audit practice still get last month's behavior from a tax-lookup plugin, although its maintainer pushed an update days ago. A colleague's brand-new plugin in the same Git repository is not reaching members either.

One possible cause covers both symptoms. When content scanning is on in a Claude Enterprise organization, a plugin marketplace synchronization treats files that the scan cannot check according to the plugin's history. For an existing plugin, the update is skipped if the synchronization finds the problem, and the served version, the one members receive, stays as it was. A plugin new to the marketplace is stored, but its scan ends `errored`, which withholds it from members.

Marketplace validation in the Plugins API reports no error for such files, because it runs no content scan. A clean validation report therefore does not rule this cause out.